A nonprofit's developer compares each staffer's Claude Enterprise spending this week with last week. Rerunning the report later gives different totals, and the final day often looks oddly low.

That matches how the Usage and Cost Analytics API reports cost: figures for recent days can still change, and the last day might be partial. To leave that day out, set both `starting_at` and `ending_at` 1 day earlier, which keeps two 7-day halves. A window of June 9 to June 23 becomes, in the Python SDK:

```python
client = anthropic.Anthropic()

cost_rows = client.beta.organization.analytics.cost.list(
    starting_at="2026-06-08T00:00:00Z",
    ending_at="2026-06-22T00:00:00Z",
    time_bucket_width="1d",
    actor_types=["user_actor"],
    group_by=["actor"],
    limit=1000,
)
```

The shift drops the possibly partial day, although other recent days may still be revised. This `client.beta` call needs an Admin API key with `read:analytics`.